Sofia writes Model Context Protocol (MCP) servers in a language other than TypeScript. She has three questions about MCP Apps, the official extension for interactive user interfaces over MCP: how people will find her app, how it fits inside an agent's workflow, and who handles SDK support for her language.

The MCP Apps Working Group coordinates with a different community group on each. Discovery, distribution and metadata are shared with the Registry WG. Interactive UI within agentic flows and task lifecycles involves the Agents IG. Per-language SDK support is coordinated with the SDK WG, which is related for SDK consistency and support beyond the TypeScript reference implementation. Sofia's language question therefore touches the SDK WG, her listing question the Registry WG, and her agent question the Agents IG.